The `anthropic_external_key` resource starts key attachment on each platform the Anthropic Terraform provider covers here, but what follows varies with the provider block's platform. Grant Anthropic access to the key first.

- Claude API: apply the resource alone, validate the key, and then set `external_key_id` on the `anthropic_workspace`.
- Claude Platform on AWS: declare the resource and set `external_key_id` on an `anthropic_workspace`. The key is checked as it is attached.
- Claude Models on Google Cloud (Anthropic managed): apply the resource, then verify the key and attach it in the Claude Console.

An attached key can't be detached or replaced.